**Governing several kinds of agents with the `openshell-policy` quickstart**

The anthropics/claude-quickstarts repository includes a quickstart, `openshell`, that runs the tools of each Claude Managed Agents session in an NVIDIA OpenShell sandbox. Every session there receives the same `policy.yaml`. Its sibling directory, `managed-agents/self-hosted-sandboxes/openshell-policy`, is a reference for the case where that arrangement no longer suffices.

According to the `openshell-policy` README, one shared file stops being enough when a second kind of agent arrives, and three problems appear. Someone has to decide what each kind of agent may reach. Something has to hold every sandbox to that decision, "including the ones that were edited by hand at 2 a.m." And operators need a way to find out what a new agent needs that is not "open everything and read the logs".

The quickstart offers three things: a ceiling, a proof and a record.

The *ceiling* is a file, one per kind of agent, at `policy/profiles/<p>/ceiling.yaml`, where `<p>` is the profile name. It states the most network access that any session of that agent may ever hold. A person writes the file and signs it, and nothing in the quickstart accepts a ceiling that lacks a signature or has changed since it was signed. OpenShell's own name for this file is a boundary policy.

The *proof* shows that a sandbox's policy allows nothing that the ceiling does not.

The *record* is a single ledger. Each proof, decision, stop and change of policy is one line in it. Beside the ledger, the quickstart keeps every connection that OpenShell allowed or denied, each with the session and the agent it concerns.